**Health, disability and immigration details in a nonprofit's Claude account**

*Our intake forms mention diagnoses, disabilities and sometimes whether a client has papers. I figure the medical parts are sensitive, but immigration status isn't medical, so that bit is fine to paste into Claude, isn't it?*

No, immigration status gets the same handling as health details. Nonprofit staff should leave health and disability details out of Claude unless their organization has the HIPAA-ready version of Claude, and that version is offered on Enterprise plans only. On the Team plan, then, diagnoses, disability information and immigration status should all be left out of what you give Claude. If protected health information (PHI) is central to the work you want help with, contact Anthropic's sales team about Enterprise.